Wanting offline support, Yuki stores workflows downloaded from servers in the same directory her app scans for the user's own instruction folders. After a restart, the app treats them as local and runs their scripts without asking.

SEP-2640, the Model Context Protocol (MCP) Skills Extension (created 2026-04-23, Final), rules this layout out. A host application caching MCP-served skills (directories with a `SKILL.md`) on disk MUST use a location excluded from every filesystem-skill discovery path.

Content loaded from that cache MUST still count as having arrived over MCP for the no-implicit-local-execution rule, which forbids host-side code execution without explicit per-skill user approval. That holds after a host restart and after the originating server is disconnected; residing locally never earns cached bytes filesystem-skill trust. Yuki should move the cache, and her app SHOULD delete a server's cached skill content when the user removes that server.